**Is a 10-minute idle timeout enough on our load balancer?**

*I've run proxies for years and usually leave buffering on. For file uploads to our self-hosted Claude Managed Agents server, I set the idle timeout to exactly 10 minutes. Good to go?*

Both settings need a change. For Files API uploads, which go to `POST /v1/files`, the proxy's idle timeout should be longer than 10 minutes, so exactly 10 falls short. Buffering should be turned off for that route.

These settings sit alongside the size and duration limits for the same route: the proxy must allow 500 MB bodies and 50-minute requests. The idle timeout and the total request time are separate requirements, so meet both. On self-hosted servers, the Files API is in preview.